# Lecture notes: typed functions, model-written arguments

An agent built on the Claude API joins two different worlds. On one side sits a function with a fixed signature. On the other sits a model, such as `claude-sonnet-5-6`, that writes the arguments for that function. A tool definition's `input_schema`, written in JSON Schema, describes what the function expects.

**Two ways the join fails.** With a non-strict tool, the model might send a value of the wrong type, or it might leave out a field that the schema requires. Either fault breaks the function and surfaces as a runtime error. Take a reservation function that declares `passengers: int`. A non-strict call might deliver the quoted digit `"2"` or even the word `"two"`.

**What strict tool use changes.** Adding `strict: true` to the tool definition makes the model's inputs follow the schema, so the same call carries `passengers: 2`. Two guarantees hold when the response's stop reason is `tool_use`:

- The `input` of the call strictly follows the tool's `input_schema`.
- The `name` of the call is valid: it is one of the tools provided, or a server tool.

The stop-reason condition is part of both guarantees, and it also governs the type safety of `passengers`.

**Where the feature belongs.** Prefer a strict definition over a non-strict one when you need to validate parameters, when function calls must be type-safe, when a tool is complex and has nested properties, or when you are building an agentic workflow. The last case follows from a design requirement: a reliable agentic system depends on guaranteed schema conformance.